Speculative prompt caching changes the order of work in an application that calls the Claude API. Cache warming, meaning the loading of context into the prompt cache ahead of the real request, begins immediately when the user starts typing. It completes in the background while the user continues to type. The user then submits the question, and the API uses the warm cache to generate the response. The Claude Cookbook published this four-step sequence on May 15, 2025.